**Q: I'm new to co-browsing. If an agent is looking at my customer's form, how do I stop them from seeing certain inputs?**

The Form Completion Assistant quick start in the partner-built Zoom plugin (Anthropic's knowledge-work-plugins repository) does this in two parts. First, the settings given to the Zoom Cobrowse SDK include a `piiMask` object, with `maskType` set to `"custom_input"` and `maskCssSelectors` set to `".pii-mask"`. That selector tells the SDK which elements to hide from support agents.

```javascript
piiMask: {
  maskType: "custom_input",
  maskCssSelectors: ".pii-mask"  // Hide sensitive fields
}
```

Second, every sensitive input in the HTML gets the matching class, as with the date of birth field in the sample loan form:

```html
<input name="dob" class="pii-mask" type="date" placeholder="Date of Birth">
```